A principal investigator juggling grants, teaching and six students has tried keeping a background document for his AI chats, and abandoned it within a month. He wants Claude to get to know his work without adding another chore.

Claude's memory fits someone in his position. When it is turned on, Claude takes notes on what he says and brings them into later chats, so the context builds up while he works and costs him no effort. There is a trade-off: Claude, not he, chooses what goes in. For that reason he needs to read the memory from time to time. Opening Settings and finding the memory section shows him what has been kept, and he can edit it on the spot.